Priya runs a two-person startup whose product books calls for independent tutors. Every tutor has a separate Zoom account, and she wants her app to schedule lessons in each tutor's own account. She needs a worked plan for that.

The partner-built Zoom plugin for Claude, in Anthropic's knowledge-work-plugins GitHub repository, includes a use-case guide titled "Building a SaaS App with Zoom OAuth Integration". It describes a multi-tenant SaaS application that uses Zoom User OAuth, so each user authorizes the app individually. Its example is a meeting scheduling SaaS much like Priya's. That app lets users authorize access to their Zoom account, creates meetings on their behalf, lists their meetings, stores and refreshes tokens securely per user, and handles token expiration and refresh automatically.